**Q: Our backend uses Zoom S2S OAuth and fetches a fresh token before every API request. That seemed like the safest way to avoid expiry. Is it fine to leave it like that?**

The OAuth token lifecycle guide in the partner-built Zoom plugin (Anthropic's knowledge-work-plugins repository) marks that pattern as wrong. S2S OAuth access tokens last 1 hour, and the guide recommends caching the token in Redis and reusing it. The cache entry gets a TTL (time to live) that is 10 seconds shorter than the token's lifetime, which Zoom reports in seconds as `expires_in`:

```javascript
await redis.setex('zoom_token', expires_in - 10, access_token);
```

With that buffer, the cached entry disappears shortly before the token itself expires, and the app requests a new token only when the cache is empty.